`zoomCampaignSdk:ready` and `waitForReady()` are the two readiness checks that the Zoom plugin's `virtual-agent/web` skill names for the Zoom Virtual Agent web SDK. Under the skill's hard guardrails, SDK calls should be gated behind one of them, and `show`, `hide`, `open` and `close` must not be called until the SDK has initialized. The skill, which belongs to the partner-built Zoom plugin in Anthropic's knowledge-work-plugins repository, words the two rules this way:

```markdown
- Gate calls behind readiness (`zoomCampaignSdk:ready` or `waitForReady()`).
- Do not call `show/hide/open/close` before SDK initialization.
```